**Worked example: a sweep request under eval-audit-and-sweep**

Suppose a developer has an existing LLM eval and asks Claude, "what's the cheapest config that still passes?" The eval-audit-and-sweep skill in Anthropic's anthropics/cwc-workshops repository shapes what happens next.

Claude starts by locating the eval. It needs three things: the golden set (the eval's reference examples), the judge or scoring function, and the entrypoint that runs one full pass. This developer named no directory, so the skill has Claude ask for one.

Next comes routing. The developer's question is one of the phrasings the skill assigns to Phase 2, the model and parameter sweep, as is "which model should I use." Had the developer written "review my eval" or "is my eval any good," Claude would have turned to Phase 1, the audit.

Before anything launches, Claude checks in once through `AskUserQuestion`. That single pass confirms model access, the number of examples per cell (one cell being one combination of model and parameter settings), the number of trials to average over, and a concurrency cap if the developer is worried about rate limits. All three model families appear pre-selected by default, under the wording "deselect any model you don't have API access to" and not "which do you want." Claude does not offer to shrink the grid, which is the full cross-product of every callable model and all applicable parameter dimensions.

The skill supplies no runnable sweep script, since every eval framework is structured differently. Claude reads the developer's eval code, applies the principles in the skill's reference files, and writes the glue code this codebase needs, reshaping the example fragments as the step "Adapt, do not transplant" directs.